A manufacturer lost a warehouse of inventory through a vendor's conduct, and the vendor points to a contract clause capping what it owes. The manufacturer's counsel asks whether conduct bad enough can get past that cap. The claim-chart skill in Anthropic's claude-for-legal Litigation Counsel plugin includes a template for gross negligence or recklessness and notes that the claim is often relevant to defeat contractual limitations of liability and to support punitive damages. The baseline elements are duty of care, an extreme departure from the standard of care, actual and proximate cause, and damages. The template warns that definitions vary meaningfully by jurisdiction, so counsel confirms the local wording in the pattern instruction or statute, which controls, before mapping begins.